**I tried to enable async tools while configuring my Claude Managed Agents session, guessing `.async_tools(true)` would do it in Rust. Is that the right shape?**

The method name is right, but the argument is a typed value. In the Anthropic Rust SDK you pass `BetaManagedAgentsSessionAsyncToolsParams::enabled()` to `.async_tools(...)` on `SessionCreateParams`, the parameters used to create a session. The call comes after `.build()`:

```rust
use anthropic::types::beta::sessions::{
    BetaManagedAgentsSessionAsyncToolsParams, SessionCreateParams,
};

let params = SessionCreateParams::builder()
    .agent(&agent_id)
    .environment_id(&environment_id)
    .build()
    .async_tools(BetaManagedAgentsSessionAsyncToolsParams::enabled());
let session = client.beta().sessions().create(params).await?;
```

Both types come from `anthropic::types::beta::sessions`. The `create` method is under `client.beta()` and adds its beta header itself, so there is no header to set by hand.